Themes, production capacity and known goals are the basis on which one Agent Skill builds a realistic editorial calendar for organic social posts, together with an approval workflow. That skill is part of the Social Posts Skills - Automations.app plugin in the Claude marketplace, where it is listed as social-content-calendar.